Elena, a freelance game developer, wrote a Claude Code plugin purely for herself, with a background monitor and an MCP server packaged as a `.dxt` file. She has been copying it into each game's `.claude/skills/` folder. In every project she must trust the folder first, the bundled server is skipped, and the monitor doesn't run.

Those rules exist because Claude Code treats a plugin inside a repository as content from the repository rather than from the user. It requires the workspace trust check, puts MCP servers through per-server approval, skips MCP bundles (`.mcpb` or `.dxt` files), and doesn't load background monitors.

Neither the trust check nor these component limits apply to a plugin under her own `~/.claude/skills/`. Elena should move the directory there, keeping its `.claude-plugin/plugin.json`. It then loads with an id ending in `@skills-dir`.